A travel-itinerary service runs on Claude Models on Google Cloud (Anthropic managed). Its reporting script already collects token totals, and now the product manager wants spending shown beside them. The developer assumes that the companion endpoint for costs will do.

On this platform, only part of the legacy Usage and Cost API is available. The usage endpoint, `/v1/organizations/usage_report/messages`, can be called through the organization-level base URL with Google Cloud credentials. The cost endpoint, `/v1/organizations/cost_report`, is not available there.

Cost data for Claude Models on Google Cloud (Anthropic managed) comes from two other places. A script can get it from the Usage and Cost Analytics API, which is in beta and reports usage and cost with more grouping and filtering dimensions. If the product manager only needs to look at the figures, the **Cost** page in the Claude Console shows them.